A web fetch tool definition carrying `"use_cache": false` tells the Claude API to skip cached copies and retrieve current content. The entry goes in the `tools` array of a Messages API request, with a `type` of `web_fetch_20260309` or later and the `name` `web_fetch`. Expect added latency, so use it only for explicit freshness requests or fast-changing sources.

```json
{
  "tools": [
    {
      "type": "web_fetch_20260309",
      "name": "web_fetch",
      "use_cache": false
    }
  ]
}
```